**Where `"message_batch_deleted"` comes from**

A Claude API response that contains the value `"message_batch_deleted"` is reporting what kind of object was deleted, in this case a Message Batch. Every successful Message Batch deletion carries this same string, whichever batch was removed, so code that parses the response can expect one fixed value. You'll find it in the `type` field of the `DeletedMessageBatch` object, which the Delete a Message Batch endpoint returns.